A local rule exception, an atypical triggering event, tolling or a waiver can make an unusual-looking due date correct, so a clinic student may confirm such a date and have it added unchanged. The student is first asked to re-check it against the cited rule and the computation-of-time rule, and nothing is written before that. This happens only when the date falls materially outside the triggering-event date plus the typical range for the deadline type; in-range dates are saved silently. The logic belongs to the `deadlines` skill in Anthropic's legal-clinic plugin (claude-for-legal repository).